# Worked example: growing from one worker to a sandbox per session on Kubernetes

A platform team already operates a Kubernetes cluster and wants its Claude Managed Agents sessions to execute tools there. They use a `self_hosted` environment on the Claude API. That environment behaves as a work queue, and an environment worker (a process on the team's own infrastructure) claims each session and runs the tool calls that Claude requests.

**Step 1: opt in to the beta.** Self-hosted sandboxes are a beta feature, and they require the beta header `managed-agents-2026-04-01`.

**Step 2: decide how workers start.** Two deployment patterns are open to the team. A worker can stay up as an always-on process, or workers can be triggered from webhooks. The team begins with a single always-on worker to prove the path end to end.

**Step 3: send work.** With the Python SDK, they create a session that targets the environment:

```python
session = client.beta.sessions.create(
    agent=agent_id,
    environment_id=environment_id,
)
```

Here `agent_id` and `environment_id` hold the IDs of their agent and their self-hosted environment. The session waits in the queue until a worker claims it. With no worker connected, it remains queued and does not fail.

**Step 4: give each session its own sandbox.** The team later wants one sandbox for every session. Three launch mechanisms support that arrangement: the Helm chart on Kubernetes, a spawn script, and the SDK poller. Since Kubernetes is their target, they pick the Helm chart, which is the route Anthropic describes for running these sandboxes on Kubernetes. A team without a cluster would look at the spawn script or the SDK poller.